The AI Fluency Index, an Anthropic Education Report originally published February 23, 2026, measured 11 observable behaviors that Anthropic takes to represent skilled collaboration with AI. To find those behaviors, Anthropic applied its privacy-preserving analysis tool to 9,830 Claude.ai conversations that each included several back-and-forths with Claude. The report stated that no personally identifiable information appears in the analysis.